**Choosing tasks for MCP server prompts**

MCP server prompts, the pre-built instructions a server offers its clients, should focus on tasks that are central to the server's purpose. They are meant to provide value that users couldn't easily get on their own, and to represent the author's expertise in the domain the server covers. A prompt for reformatting documents in Markdown, for example, suits a server that works with documents.